A code review at an audiobook studio turns up a curious line in an old script. The script had Claude Sonnet 3.5 write long chapter summaries for narrators, and every Claude API request it sent included this header:

```
anthropic-beta: max-tokens-3-5-sonnet-2024-07-15
```

The reviewer wonders whether the long summaries depended on it. They did for about five weeks. The header arrived on July 15, 2024, as the way to get outputs of up to 8,192 tokens from Claude Sonnet 3.5. On August 19, 2024, outputs of 8,192 tokens on Claude Sonnet 3.5 left beta and stopped requiring `max-tokens-3-5-sonnet-2024-07-15`. From that date, the studio's requests to Claude Sonnet 3.5 could get outputs of that length without the header, so the line in the script was a leftover from the beta period.